The support channel of an aquarium-supply shop's internal agent platform fills with screenshots of error numbers, and the maintainer wants a short triage list. The shop runs self-hosted Claude Managed Agents with environment variable credentials, which keep only a placeholder in the sandbox while the egress gateway, `cma-egress`, puts the real secret into outgoing requests.

Three status codes point to three different places:

- `400` comes from the server when a request to create a credential breaks one of the server's own rules. The error names the field to fix.
- `403` comes from the gateway when a sandbox requests a host that isn't on the allowed list, `egress.allowed_hostnames`.
- `503` on every request, on Kubernetes, probably means that the cluster's network rewrites the pods' addresses. The gateway tells sandboxes apart by pod address, so it needs those addresses unchanged.